**C#: the old `Anthropic.Mcp` installs fine beside `Anthropic` 13.0.0, so can I leave it?**

I'm upgrading our .NET code for Claude API version `2026-10-21`. Nothing complained at install time, so I assume the companion packages are compatible.

**Answer:** A clean install does not prove compatibility here. An earlier companion package will install alongside 13.0.0, but it can fail at run time. Version 13.0.0 of the C# `Anthropic` package is the first to use API version `2026-10-21`, and version 1.0.0 of each of these needs it:

- `Anthropic.Bedrock`
- `Anthropic.Vertex`
- `Anthropic.Foundry`
- `Anthropic.Aws`
- `Anthropic.GoogleCloud`
- `Anthropic.Mcp`

Bring whichever of them you use, including `Anthropic.Mcp`, to 1.0.0 in the same upgrade as the main package.